**From 5.7k tokens to about 1k: where the script-writing reference went**

A tool description that took up 5.7k tokens of prompt shrank to about 1k tokens in Claude Code 2.1.248. The saving came from relocating the script-writing reference, which now ships with Claude Code as the bundled `workflow-authoring` skill instead of sitting in the description. The tool whose prompt footprint was cut this way is the Workflow tool.